AI Chat has to be turned on in a user's Benchling account before that user can work with Benchling's scientific AI from inside Claude. The Claude marketplace page words the condition this way: "To use, AI Chat must be enabled in your Benchling account." It applies to the Benchling connector for Claude.